Six separate jobs in Google Analytics 4 (GA4) each have their own skill in one Claude marketplace plugin. Checking key events falls to ga4-key-events-check, finding wasted paid traffic to ga4-paid-traffic-quality, and auditing a property to ga4-property-audit. Summaries of results come from ga4-results-recap, setup repairs from ga4-tracking-fix, and explanations of falling traffic from ga4-traffic-drop-diagnosis. All six ship together in Google Analytics Skills by PaidSync.ai.